Many security tools are built to find vulnerabilities, while fixing them is the stated focus of one Claude Platform customer profiled on claude.com. That company automates three stages, namely investigation, prioritization and remediation, so that the whole vulnerability lifecycle is covered, and its agents take on critical security tasks for Fortune 1000 enterprises. The company is Cogent, a North American startup in the cybersecurity industry and an applied AI lab.